**A teammate told me the Checkout.com plugin for Claude is only a documentation helper and can't tell me what state a real payment is in. Is that so?**

Your teammate is mistaken. The plugin's Claude marketplace listing describes investigating payment operations as one of the uses of the Checkout.com MCP, the tool set that the plugin supplies. In the listing's words, you can "Query payment data and statuses, and review your payment operations." Documentation search and onboarding guidance are the other listed uses. Lookups of payment details and payment history in your Production account are read-only.